The grant-rfp-writer skill in Anthropic's Small Business plugin keeps a record of declined bids. Its go/no-go reference says every no-bid goes in the pipeline with its reason, because solicitations recur and next year's decision then takes ninety seconds instead of an evening. A no-bid should be revisited when its reason changes, for example when past performance grows, certifications get issued or bonding capacity rises. The reference calls a no-bid list reviewed once a year, which turns into a target list, the most useful thing the skill produces over time.